A solo developer, Rafael, runs a recipe website whose backend calls Claude with an API key. He left his Claude account open on a coworking space computer and wants to sign out everywhere, but he hesitates because he fears that the site will go down.

He can go ahead. Logging out of all active sessions, done from Settings > Account at claude.ai, doesn't affect API keys, so the key that his website uses is untouched. What the logout does end is his sign-in on web browsers, mobile devices, desktop applications, tools such as Claude in Chrome and Claude in Slack, and Claude Code, including tokens created with `setup-token` for continuous integration (CI). The same rule matters in reverse: someone worried about an exposed API key should not count on this logout to deal with it.